Claude in Academy lets users ask Claude questions while learning in Claude Academy, and it handles those questions and their answers in a specific way. They aren't saved to chat history, either in Claude Academy or in Claude. They aren't added to memory, and they aren't used to train models. They are, however, kept for a limited time for safety.